# The raw data delegate for screen shares in the Zoom Video SDK

An app built on the Zoom Video SDK for Windows can take the pixels of a shared screen and process them itself, instead of letting the SDK draw them. The Zoom plugin in the anthropics/knowledge-work-plugins repository (`partner-built/zoom-plugin`) demonstrates this in the Windows screen-share subscription guide of its video-sdk skill. The central piece is a delegate, an object whose methods the SDK calls when something happens. For raw share frames, the delegate derives from `IZoomVideoSDKRawDataPipeDelegate` and overrides two methods.

The first, `onRawDataFrameReceived(YUVRawDataI420* data)`, receives each frame as a `YUVRawDataI420*`. The example returns at once when that pointer is null, and otherwise reads the frame's size with `GetStreamWidth()` and `GetStreamHeight()`.

The second, `onRawDataStatusChanged(RawDataStatus status)`, reports the state of the stream itself: `RawData_On` means the share raw data stream has started, and `RawData_Off` means it has stopped.

The example names its class `ShareRawDataDelegate`. Its constructor accepts a `std::function<void(YUVRawDataI420*)>`, and every frame is passed on to that function, which is where the app might save the frame to a file, apply effects or send it to an encoder.

```cpp
class ShareRawDataDelegate : public IZoomVideoSDKRawDataPipeDelegate {
private:
    std::function<void(YUVRawDataI420*)> frameCallback_;

public:
    ShareRawDataDelegate(std::function<void(YUVRawDataI420*)> callback)
        : frameCallback_(callback) {}

    void onRawDataFrameReceived(YUVRawDataI420* data) override {
        if (!data) return;
        int width = data->GetStreamWidth();
        int height = data->GetStreamHeight();
        if (frameCallback_) {
            frameCallback_(data);
        }
    }

    void onRawDataStatusChanged(RawDataStatus status) override {
        switch (status) {
            case RawData_On:
                // Share raw data stream started
                break;
            case RawData_Off:
                // Share raw data stream stopped
                break;
        }
    }
};
```